**A "quick" mode and a "deep" mode in one app**

*My product has a toggle between light and thorough answers. How would I build that on Claude Mythos 5.2? Small versus large token budget?*

Build the toggle on the effort parameter, which controls how deeply the model reasons. Claude Mythos 5.2 and Claude Fable 5.2 support all five effort levels in the Messages API, and a request that sets none runs at `high`.

A token budget won't work. Manual extended thinking, `thinking: {type: "enabled", budget_tokens: N}`, returns a 400 error on both models. Your light mode can't switch thinking off either, since `thinking: {type: "disabled"}` is also a 400. Adaptive thinking is always on for these two models, which means the model itself determines when to think and how much.